**Presenter's script: showing async tools live**

*Setup.* A Claude Managed Agents session (beta header `managed-agents-2026-04-01`) created with async tools on, an agent with a slow custom tool named `deploy`, and the event stream on screen.

*Say:* "Slow tools normally leave users waiting. With async tools, the agent calls tools from short scripts that it writes, so it can answer us while a call is open. Our client answers each call when its event arrives."

*Do:* Ask for a deploy. Point at the first two lines, where `E1` is the ID of the call's event.

```text
agent.custom_tool_use      E1, deploy
session.status_idle        requires_action, event_ids: [E1]
```

*Say:* "The session is idle because nothing else is running while our tool works. The client started `E1` when the first event arrived, so it ignores this one. `E1` can be listed again, and we still run it just once."

*Do:* Send the `user.message` "While that runs, draft the release note." The draft can come back as an `agent.message` before the client sends `user.custom_tool_result`. After the result, look for a message about the deploy's outcome and `session.status_idle` with `end_turn`.

*If the order differs,* say so plainly. That sequence is one of several correct ones, and client code shouldn't rely on a response arriving ahead of a call's result.

*Likely audience question:* "With three calls open, must we answer them in sequence?" No. Answers can go out in any order and while the session is `running`, except that a custom tool call's confirmation must be sent before its result. Answer each call without waiting for more, since the server can hold a call back until others are answered.